`medium` effort on Claude Fable 5.2 fits interactive coding, chat, and everyday knowledge work. One step up, `high` effort fits hard coding, research, agentic work, and long runs that nobody is attending. Effort controls how much the model thinks, how many tools calls it makes, and how many tokens it uses, and it also affects speed: a Claude Fable 5.2 turn at `high` takes noticeably longer to finish than a turn at `medium`.